Yuki writes a Java briefing bot for a newsroom. Right now she pastes in search results by hand and runs any number crunching in a separate script. She would rather have Claude look things up online and run code, and she needs to know which SDK versions support each.

Both capabilities reached the Anthropic Java SDK, months apart. Web search capabilities for the Claude API were added in 1.4.0, released 2025-05-07. Support for the `code-execution-2025-08-26` tool came in 2.6.0, released 2025-09-02. An earlier code execution tool had arrived in 2.0.0, but the `code-execution-2025-08-26` version specifically dates from 2.6.0. If Yuki is still on 1.4.0, the move to 2.6.0 crosses 2.0.0, which was a breaking release.